**Where do I get the public keys for checking transparency log signatures, and can I take our origin from the same response?**

The verifier key set for the Access Transparency transparency log (beta) comes from the Compliance API at `GET /v1/compliance/transparency_log/keys`:

```bash
curl --fail-with-body -sS \
  "https://api.anthropic.com/v1/compliance/transparency_log/keys" \
  -H "x-api-key: $ANTHROPIC_COMPLIANCE_ACCESS_KEY" \
  -H "anthropic-version: 2026-10-21"
```

The JSON has three top-level fields: `type`, whose value is always `transparency_log_keys`; `origin`, the line that every checkpoint of this log carries; and `log_keys`, the array of keys.

Don't rely on `origin` for verification, since it is informational only. Copy your organization UUID from the Organization page in the Claude Console, build `axt.anthropic.com/<organization UUID>` yourself, and compare each checkpoint's origin line against that string.